`role_assignment_granted` and `role_assignment_revoked` are activity types in the Claude Compliance API feed (`GET /v1/compliance/activities`). The first records that a role on a resource was granted, and the second records that one was revoked. Both share six optional, nullable fields: `resource_id`, `resource_type` (for example "chat_project", "skill" or "plugin"), `role` (for example "skill:viewer" or "plugin:viewer"), `target_id`, `target_type` and `target_email`. The three `target_` fields describe the grantee.

```
GET /v1/compliance/activities?activity_types[]=role_assignment_granted&activity_types[]=role_assignment_revoked
```